Before recording a screencast for his students, Owen has been moving Claude Code's automatically kept memory files aside by hand so that the demo starts clean. A variable does this more simply.

Auto memory is the Claude Code feature in which Claude creates memory files and loads them. With `CLAUDE_CODE_DISABLE_AUTO_MEMORY` set to `1`, it is disabled, and Claude neither writes nor loads auto memory files:

```bash
export CLAUDE_CODE_DISABLE_AUTO_MEMORY=1
claude
```

The variable also works in the opposite direction. Suppose Owen's settings contain `autoMemoryEnabled: false`, but he wants to show the feature in a later lesson. A value of `0` forces auto memory on even though that setting would otherwise disable it:

```bash
export CLAUDE_CODE_DISABLE_AUTO_MEMORY=0
claude
```